**We shortened chat replies with a conciseness prompt, yet the Markdown files from our Claude Opus 5 docs generator still run for pages. Did the prompt fail?**

Chat length and file length are two different behaviors. Reports, summaries and Markdown documents that Claude Opus 5 saves to disk often come out longer than those from prior models, separately from how verbose its conversational replies are. Any product that ships Claude-authored documents should carry a dedicated instruction about them:

```text
Match the length of written documents to what the task needs: cover the substance, but do not pad with filler sections, redundant summaries, or boilerplate.
```

Keep your chat conciseness instruction, and add this calibration beside it for the written deliverables.